Two hand-kept spreadsheets sit in the repository of a fleet-maintenance app, one for the Claude API and one for Claude Models on Google Cloud (Anthropic managed). Each tracks which models may serve trucking customers whose safety data lives in a bucket that the vendor holds.

A single sheet is enough. The arrangement is Enterprise Frontier Safeguards (EFS) for customer traffic, and these two platforms share one list of 16 supported models, all in beta on the Messages API:

- Claude Fable (three): 5.2, 5.1, 5
- Claude Opus (seven): 5.6, 5.5, 5, 4.8, 4.7, 4.6, 4.5
- Claude Sonnet (four): 5.6, 5.5, 5, 4.6
- Claude Haiku (two): 5.5, 4.5

The shared list does not extend to Claude Models on Google Cloud (Google managed) or Amazon Bedrock (bedrock-runtime), which list only the three Fable models.